**Stating the team's present work and testing requirements**

Besides lasting rules, a project-level CLAUDE.md can describe what is under way right now. In the sample from Anthropic's guide "Scaling agentic coding across your organization", the team is implementing distributed task execution, puts its attention on fault-tolerance and recovery patterns, and requires both unit tests and integration tests for all scheduling logic. That information appears under the last of the sample's four headings, `## Current Sprint Focus`.